A Helm rollback to your old certificate authority (CA) on a Claude Enterprise MCP tunnel is done by hand, not with `helm rollback`, and works while the old CA is active with more than 90 days left. Set `certificates.caSecret` to the old Secret's name and run setup again (`setup.force=true`, or one Argo CD full sync with `setup.skip: false`, then back to `true`). Repeat the check and restart using the old `ca.crt` before anyone revokes the new CA. Don't revoke the old CA. Last, revoke the unused certificate and delete the new Secret.